**Q: Is there anything to do during the review, or do we just sit tight? I figured once the EFS application from our vendor's link was in, our part was over until approval.**

Two things still deserve your attention. First, check the application's page in Anthropic's Verification Portal. It shows when to expect a decision, and it lists anything you need to answer or try again. Second, if you plan to use Enterprise Frontier Safeguards (EFS, in beta), start preparing for the program requirements now. They can take time to meet, and you confirm them when you turn on EFS after approval. The decision itself arrives by email from Anthropic, and the status on the page tells you the next step.